A Managed Agents deployment on Claude Models on Google Cloud (Anthropic managed) starts its scheduled runs without re-checking whether its creator still has access. The check took place once, at the time the deployment was created. For that reason the deployment has to be stopped directly, and there are two ways to do so: pause it or archive it. Revoking the creator's access, such as its `roles/claude.user` grant on the Google Cloud project, does not stop it.